After writing a prep document, the `/pre-meeting` skill in Anthropic's Claude for Financial Advisors plugin has Claude run only the follow-ups the advisor accepts. Each result is folded into the file already written, either in the Further reads block of the Portfolio Review section or in Talking Points where it belongs there, accepted research topics included. Claude is not to start a second document or add a trailing section. If the advisor declines or does not answer, the document stands as written and nothing is marked pending.